Besides a connect token from another tunnel, `invalid credential` in an MCP tunnel client's log in Claude Enterprise has four causes:

| Cause | Fix |
| --- | --- |
| Your tunnel ID differs from the tunnel's page | Correct the wrong ID. |
| The tunnel is archived | Create a new tunnel with the Helm or Docker Compose setup; archiving is permanent. |
| Research preview tunnel for chart 2 or earlier, marked "This is a beta tunnel" | Upgrade from research preview. |
| Your plan or compliance configuration rules out tunnels | Contact your Anthropic account team. |